**Keeping the template, checklist and conventions attached**

Teams that write design docs with Claude Cowork rely on the same standing materials: an RFC template that sets the shape of a design proposal, a checklist used in review, and house conventions for writing. To have these stay attached to the work, take the RFCs folder and create a project from it.